The Models API, queried live, is one reliable place to settle questions about Claude model capabilities; current documentation is the other. Per-model defaults, parameter support and per-platform feature availability change across releases. That covers whether a model accepts `effort`, which effort levels it supports, what happens when `thinking` or `effort` is omitted, and whether a feature is available on Amazon Bedrock, Vertex AI or Microsoft Foundry. None of these answers should be assumed.